**Claude Code configuration files on Windows**

Claude Code's configuration files on Windows fall into two groups: user settings and state under `$env:USERPROFILE`, and project-specific settings inside each project directory. PowerShell removes the settings and cached data like this:

```powershell
# Remove user settings and state
Remove-Item -Path "$env:USERPROFILE\.claude" -Recurse -Force
Remove-Item -Path "$env:USERPROFILE\.claude.json" -Force

# Remove project-specific settings (run from your project directory)
Remove-Item -Path ".claude" -Recurse -Force
Remove-Item -Path ".mcp.json" -Force
```

Running these deletes all settings, allowed tools, MCP server configurations, and session history.